**I'm an associate juggling several clients. If I use Anthropic's `ip-legal` plugin for all of them, how do I stop one client's details from showing up in another's work?**

The matter-workspace skill exists for this. It is part of the IP Counsel Plugin (`ip-legal`) in the claude-for-legal repository and is meant for multi-client practices. With it you create, list, switch between and close matter workspaces. Each client or matter is isolated in its own workspace so that context does not leak from one to another. The command is `/ip-legal:matter-workspace`, which offers new, list, switch, close and none, and the plugin's README marks it as being for multi-client private practice only.